**The Prior Authorization Review Skill: purpose and structure**

The Prior Authorization Review Skill (`skills/prior-auth`) is a Claude Code skill in Anthropic's Claude for Healthcare plugin, published in the GitHub repository anthropics/healthcare. It helps automate the review that a health insurance payer's professional performs on prior authorization (PA) requests, which healthcare providers send to the payer for a decision. The skill processes an incoming request, validates medical necessity against coverage policies, and generates a proposed authorization decision with complete documentation. The professional then reviews that proposal and signs off.

Its README names health insurance payer organizations as the target users and lists three kinds: Medicare Advantage, Commercial, and Medicaid MCOs (managed care organizations). The README claims three benefits for them: consistent, auditable decision-making; structured documentation for review processes; and clinical reviewers who are freed to focus on complex cases.

The work is divided between two subskills. Subskill 1, Intake & Assessment, gathers and evaluates the request and ends with a recommendation. Subskill 2, Decision & Notification, finalizes the decision with human oversight and generates the notification for the provider. Each subskill has a human decision point.

Those decision points match the skill's disclaimers. The skill generates draft recommendations only, and the payer organization "remains fully responsible for all final authorization decisions." Every AI-generated recommendation requires review and confirmation by appropriate professionals before it becomes a final decision. Users may accept, reject, or override any recommendation, with documented justification.